`/policy-redraft`, a skill in the regulatory-legal plugin of anthropics/claude-for-legal, tells Claude to verify that the rule behind a redraft is current. It borrows the rule-status check from the plugin's policy-diff skill for this. If Claude cannot confirm the rule's status, the skill directs it to emit a banner reading `⚠️ RULE STATUS UNVERIFIED`. The banner text warns that final rules are frequently stayed, enjoined, delayed or rescinded after publication.